The fast mode rate limit on Claude Platform is a dedicated limit, kept separate from standard rate limits. It applies to fast mode, the premium option for higher output tokens per second. When usage exceeds it, the API responds with a `429` error and a `retry-after` header that says when capacity is available. On Claude Models on Google Cloud (Google managed), rate limits and quotas are managed by Google Cloud.